**I assumed `refuse` forces a sandbox on every SSH host, but Claude Desktop sessions still start without one. We allow all network hosts. Related?**

Very likely. Setting `sshHostSandboxUnavailable` to `refuse` stops SSH Code sessions where the sandbox from your policy can't start. If your configuration asks for no sandbox, sessions still run. That is the case when `allowedEgressHosts`, the network access key, contains `*` and `allowedWorkspaceFolders`, the list of folders users work in, is unset.

On a device whose only configuration is the local configuration file, an unset `allowedEgressHosts` doesn't turn on the sandbox by itself either.

Both keys reach well beyond SSH sessions, so read their configuration entries before you change them.